**Can someone sort the tools for me? With a self-hosted Managed Agents sandbox, which ones run in my network and which don't?**

For Claude Managed Agents (beta) with a self-hosted sandbox, the split looks like this:

- **Inside your network:** the bash tool, the file tools, and any custom tools that your worker serves. The worker is the program that you run to carry out tool calls on your machines.
- **On Anthropic's side:** the web search and web fetch tools, which do not run in the sandbox.

MCP servers are a separate case. Anthropic, not your worker, makes the connection to the agent's MCP servers, so hosting the sandbox yourself doesn't route those connections through the worker.